Feeding plans at a salmon farm come from an agent that reads oxygen levels from a sensor gateway. When the gateway jams, the shift manager watches a spinner for more than five minutes before the agent learns that anything went wrong.

The farm's developer wrote the integration in Go, as a self-hosted worker for Claude Managed Agents (beta). The worker wraps the gateway's MCP server, and the MCP client that talks to it was created without a timeout. In that configuration, the Go worker leaves a hung call unanswered for 325 seconds. At that point the worker's tool call limit acts as the backstop and converts the call into an error tool result. No error arrives before then. The remedy is in the worker's own code: give the MCP client a timeout that suits a sensor reading, well under 325 seconds.